**How do I start a tabular review in the corporate-legal plugin? Exact command, please.**

Run this slash command from the `corporate-legal` plugin in Anthropic's `anthropics/claude-for-legal` repository:

```
/corporate-legal:tabular-review
```

The skill's description also lists the requests it is meant for. It says to use `tabular-review` when a user says things like "tabular review", "review grid", "build a grid", "extract these fields from these contracts", "give me a spreadsheet of" or "batch review". The same applies when a user points at a folder of documents and asks to compare them. What comes out is a table with a row for each document, a column for each data point, and a citation for every cell.